**Q: I tightened my agent's system prompt and need the hosted copy in Claude Managed Agents to match. Do I have to delete the agent and recreate it?**

No. Keep the definitions as version-controlled files, `agents/<name>.md` for the agent and `environments/<name>.yaml` for its sandbox environment, and let the `ant` CLI (2.18.0 or newer) sync them to the platform. Running `ant apply` again after an edit updates what it created:

```sh
ant apply --dry-run -v agents/triage.md environments/triage.yaml
ant apply agents/triage.md environments/triage.yaml
```

The first command prints the full plan and changes nothing. The second asks, then applies. Name the files explicitly. Passing `.` or a directory makes `ant` walk it and create anything else that looks like a resource. Keep `claude-lock.json` beside the files, or the next apply creates duplicates.